**Q: What counts as "system" variation in sysVI?**

In the scvi-tools skill of Anthropic's bio-research plugin, the sysVI reference says that sysVI (System Variational Inference, an extension of scVI) separates variation into two kinds. System variation covers technology, study and lab effects. Biological variation covers cell type, state and trajectory. The difference between a 10x dataset and a Smart-seq2 dataset is an example of a technology effect, and the reference's workflow records it in a `system` column holding the values "10x" and "Smart-seq2". Needing to separate these system effects from biological variation is one of the three situations for which the reference says sysVI extends scVI; the other two are very strong batch effects and over-correction of biological signal by standard scVI.